A professor who runs an immigration clinic hears that the housing clinic down the hall has adopted an AI tool, and wonders whether her docket can simply follow.

Not automatically, according to the README of Claude for Law School Clinics, a plugin in Anthropic's anthropics/claude-for-legal repository. It flags several practice areas as involving heightened confidentiality: immigration, criminal defense, domestic violence, and some family and civil rights matters. Such areas require additional safeguards.

The README goes further and tells clinics to decide whether the plugin is appropriate for those case types at all. She takes up that question with her school's IT / ethics office before using the plugin on real client matters. The one-time setup interview, `/legal-clinic:cold-start-interview`, captures the decision in Part 0, ahead of any other configuration.